"Active (verification required)" is an access status that Claude in Amazon Bedrock applies to exactly two models on the `bedrock-mantle` endpoint. They are Claude Mythos 5.1, with the model ID `anthropic.claude-mythos-5-1`, and Claude Mythos 5, with the model ID `anthropic.claude-mythos-5`. Both have limited availability. The status differs from Open, which describes models such as Claude Fable 5.1 that are available to all Amazon Bedrock customers.